An Admin API key cannot archive a workload identity federation rule in the Claude API. The credential that works is an OAuth access token scoped to `org:admin`, and there are two ways to get one: have a workload identity federation rule mint it, or run the following command.

```bash
ant auth login --scope org:admin
```

This requirement belongs to the beta Archive Federation Rule endpoint, which is called with `POST /v1/organizations/federation_rules/{federation_rule_id}/archive`.